**`HTTPS_PROXY` and `NODE_EXTRA_CA_CERTS` in the `env` block**

`HTTPS_PROXY` sets a proxy and `NODE_EXTRA_CA_CERTS` names a CA certificate file for a Claude Desktop SSH session. Both go in the `env` block of `~/.claude/settings.json` on the Linux remote machine:

```json
{
  "env": {
    "HTTPS_PROXY": "http://proxy.example.com:8080",
    "NODE_EXTRA_CA_CERTS": "/etc/ssl/certs/example-ca.pem"
  }
}
```

The proxy address and the certificate path shown are examples to replace with your own. If the file already contains keys, keep them.